The binder-gauntlet skill (anthropics/life-sciences repository) prescribes a set of checks for each design round when time is short. On the shortlist of designed binders it runs B1–B4, which cover chemical liabilities, charge, hydrophobic surface and aggregation-prone stretches, along with B7 (designability), B8 (format and manufacturability) and A8 (self-association). That group takes minutes. On the current top N designs it also runs A1 (re-prediction and pose agreement), A2 (monomer refold) and A5 (function/epitope test). Designs are dropped or redesigned on the results.